**Letting a tool take the toolset's policy while keeping its entry**

There are two ways for a tool to end up with its toolset's permission policy in the Claude Managed Agents beta on Amazon Bedrock, and they have different side effects. Removing the tool's entry from the request drops it, so the tool also follows the toolset on being enabled or disabled. Sending the entry with no policy stores it with the toolset's policy from that same request. Both cases concern the entries in `configs`.